**Almost there (Claude for Government sign-in page)**

The **Almost there** page reads "You signed in successfully, but you haven't been added to an organization yet." In Claude for Government it means that the agency's identity provider signed the person in, but no routing rule matched them, or the matching rule's organization is deactivated. Routing rules place people in organizations. A tenant administrator finds the person under **Rejected sign-ins** on the Identity and access page and adds a rule that covers them.